**Porting Note: Who Sets the Beta Header?**

Teams that move memory code for Claude Managed Agents between languages, or that set beta headers themselves, need to know which header belongs on which request. Memory stores, the workspace-scoped text documents that persist across agent sessions, are a public beta with a header of their own.

**Store management.** Requests to memory store endpoints use `agent-memory-2026-07-22`, and the SDK adds it for you on every `client.beta.memory_stores.*` call. Leave `managed-agents-2026-04-01` off these requests. A memory store request carrying both values returns a 400.

**Attachment.** Putting a store into a session's `resources[]` is an operation on the session. It therefore continues to use `managed-agents-2026-04-01`, even though the request mentions a memory store.

So a single script that creates a store and then starts a session with it sends two different beta headers, one per request. Any shared helper that stamps the Managed Agents header onto all outgoing traffic has to skip the store calls.

**Method names.** The create call is spelled differently in each SDK:

| Language | Create a store |
| --- | --- |
| Python | `client.beta.memory_stores.create(...)` |
| TypeScript | `client.beta.memoryStores.create({...})` |
| Go | `client.Beta.MemoryStores.New(ctx, ...)` |

TypeScript switches to camel case, while Go names the method `New` and takes a context first.

**Before porting.** Confirm that the SDK exposes the feature at all. When `client.beta.memory_stores` is absent, the remedy is to upgrade to the latest SDK release.